A veterinary clinic chain wants an agent to move appointments around in its desktop scheduling program, and the front-desk machines have very high-resolution displays. The developer's instinct is to send every screenshot at the display's full size so that nothing gets missed.

The feature for operating a desktop program is computer use, which Claude Sonnet 5 supports on Claude Platform. It works across resolutions, but there is a ceiling: the maximum is 2576px / 3.75MP, where MP means megapixels. Full-size captures from the largest displays may exceed that, so the developer should scale them down to fit.

The ceiling is a limit, and the team need not aim for it. In Anthropic's internal computer use testing, images sent at 1080p gave a good balance of performance and cost. The clinic can start at 1080p and then run its own tests on real scheduling screens.